**I assumed Semgrep's MCP tool was only meant for touching up small AI-written snippets. Is that the ambition?**

No, the stated goal is larger than snippets. Bence Nagy, Staff Engineer at the cybersecurity company Semgrep, described the aim behind the company's open-source Model Context Protocol (MCP) tool in Anthropic's case study: "We want to create a world where you can build an entire project with AI and be confident it's secure and functional." His statement covers a whole project, and it names two outcomes: that the project is secure and that it works. The tool contributes to that aim by enabling AI assistants like Claude to scan the code they generate for vulnerabilities before delivering it.